**Q: Hit Escape in the Claude Code VS Code panel. Background agents still running. Why?**

That is the behavior introduced in Claude Code 2.1.286 (September 30, 2026). The VS Code extension changed Stop and Escape so that they ended only the current turn. Background agents were left running.

To stop a background agent, use the agent map in the extension, where agents can be stopped one by one. In practice you have two separate controls: Stop or Escape for the turn that Claude is in the middle of, and the agent map for each background agent you want to end. If you expected one keypress to halt everything, you need to stop the remaining agents individually from the map.